Marisa runs IT for a mid-sized logistics firm where every employee already signs in to work tools through Ping Identity. Her staff have started using Claude, and she is tired of them keeping a separate login for it. She wants to know whether the company's existing identity system can handle Claude sign-ins too.

It can. Claude supports single sign-on (SSO) with Ping Identity acting as the identity provider, meaning the system that confirms who a person is. Both Ping products work: PingOne and PingFederate. The integration covers Claude Team plans, Enterprise plans, and Console organizations. Marisa's firm is on a Team plan and uses PingOne, so she can connect the two, starting from Claude's Identity and access settings and working alongside the PingOne admin console.